While comparing notes, Yuki notices that the flat schema for her company's Claude Desktop settings service lists key names starting with `cowork` that differ from names used elsewhere. She maintains a bootstrap server, the HTTPS endpoint that returns each user's configuration, and wants to know which spelling is safe. The v1 schema, `bootstrap-config-v1.schema.json`, lists four earlier names: `coworkEgressAllowedHosts`, `coworkSessionRetentionDays`, `coworkVmDiskSizeGB`, and `coworkVmIpv6Enabled`. Claude Desktop 19.28495.0 or later accepts the newer names of these four keys too, while a device on an older release needs the earlier name in the response. Two other keys were also renamed, both for endpoint detection and response (EDR). Those two aren't in the bootstrap schemas, so Yuki won't find them there.